# Worked example: paging through a Bundle's domains in Claude Tag

An administrator wants the complete list of hosts that one Claude Tag Bundle allows or blocks. The tool for this is List Bundle Domains, a beta organization endpoint of the Claude API, which returns that list in pages ordered newest first by `created_at`.

**Picking the page size.** The optional `limit` query parameter controls how many items a page holds. Its default is 20, its minimum is 1 and its maximum is 100. To keep the number of requests low, the administrator asks for the maximum:

```
GET /v1/organizations/claude_tag/bundles/capp_011CZkZjLP1cWxj5EtMmdgbq/domains?limit=100
```

**Reading the first response.** The body contains `data` and `next_page`. The `data` array holds this page's `BetaClaudeTagBundleDomain` objects, with the newest at the front. The `next_page` field is a string or null. Suppose it is a string here, which means that more results remain.

**Asking for the next page.** That string is a cursor, a marker that tells the API where to continue. It goes into the optional `page` query parameter of the following request:

```
GET /v1/organizations/claude_tag/bundles/capp_011CZkZjLP1cWxj5EtMmdgbq/domains?limit=100&page=<value of next_page>
```

The cursor is opaque. It is not a page number, so `page=2` is not how to reach the second page. The administrator copies the value from the previous response without interpreting it.

**Stopping.** Each response supplies the cursor for the request after it. When `next_page` comes back null, that response was the last page, and the `data` arrays collected so far form the full list.